# Annotated listing: a receipt-reading `Program.cs` for the Claude API

The C# program below sends one scanned receipt to `claude-opus-5-6` with the Anthropic C# SDK and prints the text of the reply. Each numbered comment has a note underneath.

```csharp
using System;
using System.Collections.Generic;
using System.IO;
using System.Linq;
using Anthropic;                    // (1)
using Anthropic.Models.Messages;

AnthropicClient client = new();

string scan = Convert.ToBase64String(File.ReadAllBytes("receipt.png"));  // (2)

var response = await client.Messages.Create(new MessageCreateParams
{
    Model = "claude-opus-5-6",
    MaxTokens = 1024,
    Messages =
    [                                                   // (3)
        new UserMessageParam
        {
            Content = new List<ContentBlockParam>       // (4)
            {
                new ImageBlockParam { Source = new Base64ImageSource { Data = scan, MediaType = MediaType.ImagePng } },
                new TextBlockParam { Text = "List the items on this receipt." },
            },
        },
    ],
});

foreach (var text in response.Content.Select(b => b.Value).OfType<TextBlock>())  // (5)
{
    Console.WriteLine(text.Text);
}
```

1. Two SDK namespaces are imported, `Anthropic` and `Anthropic.Models.Messages`. The client is then created with `new()`.
2. The file's bytes become a base64 string, which fills `Data` on the `Base64ImageSource`. Its companion property, `MediaType`, is `MediaType.ImagePng` because the scan is a PNG.
3. `MessageCreateParams.Messages` is written with square brackets, the C# collection expression.
4. The `Content` of a `UserMessageParam` does not accept that shorthand. Writing `Content = [...]` stops the build with error CS9174, so the listing constructs a `List<ContentBlockParam>` from `System.Collections.Generic`. The image block is listed first and the text prompt follows it.
5. Entries of `response.Content` are wrappers that have to be opened before any text can be read. `.Value` returns the block inside, and `OfType<TextBlock>()` from `System.Linq` filters out everything that is not text. To check one block at a time, `block.TryPickText(out var text)` performs the same test.